A support team lead would like her deployed agent to keep answering messages while its tool calls are still running. She opens the Terraform configuration expecting a list of settings to fill in.

The switch is `async_tools` on the `anthropic_beta_deployment` resource of the Anthropic Terraform provider. It controls whether the agent can keep working and respond to messages while tool calls run, in each session created from the deployment. It has two optional nested attributes, `disabled` and `enabled`, and neither has any fields of its own in the schema.

```terraform
async_tools = { enabled = {} }
```

With `enabled`, the request gets a 400 if a model the agent can use does not support async tools. A new deployment defaults to `disabled`. Removing the attribute keeps the current value, so turning the behavior off later means setting `disabled`.